**`user_skill_creation_enabled` and `skills_over_mcp_enabled`**

`user_skill_creation_enabled` appears as a Boolean in the Claude Compliance API response of `GET /v1/compliance/organizations/{organization_id}/settings`. It reports whether members can upload or create their own skills and plugins in Claude, which admins control with "User-created skills". Claude Code skills and plugins stored on a member's computer are not covered by it. Another Boolean in the same response, `skills_over_mcp_enabled`, reports whether members can use the skills that connectors serve.